**Citing passages that a retrieval pipeline found**

An internal knowledge assistant might run its own search over company wikis, collect the top matches, and ask Claude to answer from them with references. This pattern is retrieval-augmented generation, or RAG. The Claude API accepts the output of such a pipeline as a first-class kind of content block that supports citations out of the box. The feature is named search results.